To avoid repeating code, Samira wrote one generic Go helper that accepts the result of any list call in her Claude API inventory report. It compiles for skill versions and user profiles. When she passes in the list of her organization's API keys, the compiler reports a type mismatch.

The cause is that the Anthropic Go SDK (anthropic-sdk-go) uses two pagination types here. `client.Organization.APIKeys.List` returns a `*pagination.Page[anthropic.APIKey]`. The List methods for skill versions, user profiles, external keys and federation issuers return `*pagination.PageCursor[...]` with their own element type. A helper declared for `PageCursor` can't take the API key result, so Samira handles that one as a `Page`.

```go
var keys *pagination.Page[anthropic.APIKey]
var profiles *pagination.PageCursor[anthropic.UserProfile]
var err error

// keyQuery: anthropic.OrganizationAPIKeyListParams
// profileParams: anthropic.UserProfileListParams
keys, err = client.Organization.APIKeys.List(ctx, keyQuery)
profiles, err = client.UserProfiles.List(ctx, profileParams)
```